A validator operator's wallet receives staking income among other incoming transfers, and she wants only the staking income merged into a monthly line. A TRES Finance rollup rule, which aggregates repetitive sub-transactions per interval, can filter by type through its optional `subtxType` field. For her the value is `REWARD`. The field takes a value from the FinancialAction enum, which the tres-rollup-rules skill in the TRES Finance plugin for Claude Code lists as follows:

```
TRACE_TRANSFER, TOKEN_TRANSFER, NATIVE_TRANSFER, DELEGATION, UNDELEGATION,
VEST, UNVEST, VALIDATOR_CREATION, REWARD, COMMISSION, GAS, FEE,
EXCHANGE_WITHDRAWAL, EXCHANGE_DEPOSIT, EXCHANGE_TRANSFER, EXCHANGE_BUY,
EXCHANGE_SELL, EXCHANGE_LOAN, EXCHANGE_SETTLEMENT, REBATE, FIAT_TRANSFER,
BURNED, ROLLUP, ROLLUP_FEE, PLUG, GROUP, FUNDING, INTEREST,
TRANSFER_DELEGATION_REWARD, REEVALUATION, PAYMENT, BANK_DEPOSIT,
BANK_WITHDRAWAL, MINING_REWARD
```

One warning applies if she later bundles her fees. Although GAS and FEE are valid values, a gas or fee rollup should use `fees: ONLY` by itself, because adding `subtxType: GAS` wrongly drops the FEE sub-transactions.